**Worked example: one call through Capitec Pulse**

Capitec Pulse is a system at the South African bank Capitec that works out why a client is calling before the call connects. Take a client who has been trying to increase their limits and decides to phone the bank.

*Placing the call.* The client calls from inside the Capitec app, already logged in, over a voice service built on Amazon Connect.

*Moving through the menu.* This takes seven seconds. During that time, agents built mainly on Claude Haiku and Claude Sonnet assemble a picture of what has probably gone wrong. The agents run on Amazon Bedrock, the route by which Capitec's own servers reach Claude. People at the bank take a different route: HR, marketing and the rest of head office use Claude Enterprise, and developers work in Claude Code through Claude Enterprise.

*Answering.* The person who picks up opens with that picture. Group CIO Andrew Baker gave the example: "We would say, hey Eduardo, I see you are trying to increase your limits. Would you like me to help you?"

*If the problem can't be anticipated.* Capitec Pulse stays quiet. Baker's principle is "Let's either be accurate or say nothing."

*Hanging up.* The picture of the caller's problem is held in memory, and Capitec Pulse destroys it the moment the call ends.

According to the Claude customer case study on Capitec, Capitec Pulse cut call-center handling time by about 30%, and client satisfaction rose by roughly 35%.